`{type, name, url}` is the complete shape of an entry in the `mcp_servers` array of a Claude Managed Agents agent. The array declares which MCP servers exist and carries no authentication. Credentials are kept separately in vaults, and each MCP server needs one there. The vault is then attached to the session, not the agent, by listing it in `vault_ids`. An agent whose servers are declared correctly is still incomplete for a run until the session has those vault credentials.